**The limit of `session.status_idle` as a cue to act**

`session.status_idle` is emitted when a Claude Managed Agents agent has stopped and awaits input, including when it is blocked on `user.custom_tool_result` or `user.tool_confirmation`. Async tools are an exception to relying on it. When a session uses async tools, a tool call can be waiting on the client even though no idle event is emitted. A client built for such sessions cannot treat the absence of `session.status_idle` as a sign that nothing is pending on its side.